**Q: I've set up a few Claude plugins before, and I like to know what operations they expose. What can the Blackbaud one actually call?**

The Blackbaud plugin in the Claude marketplace provides six tools:

- `get_constituent_details`
- `search_for_constituent_by_name`
- `search_for_event_by_name`
- `get_event_details`
- `get_gift_details`
- `generate_content`

Going by their names, two of the tools are searches by name, one for constituents and one for events. Three retrieve details, covering constituents, events and gifts. Constituents and events therefore each have both a search tool and a details tool, while gifts have only `get_gift_details`. The sixth tool, `generate_content`, is the only one whose name is not tied to a type of record.